**Identifying the parent channel behind a Claude Tag setting**

A parent channel is one of the levels from which a Slack channel's instructions, model or reply mode value can come. The Anthropic Terraform provider (public beta) gives that parent's identifier as a read-only string prefixed with `slch_`. The string is named `slack_channel_id`, and it is the sole attribute of `slack_parent_channel` under `items.sources.reply_mode`, `items.sources.model` and `items.sources.instructions` in the `anthropic_beta_claude_tag_slack_channels` data source.

```text
items.sources.reply_mode.slack_parent_channel.slack_channel_id
items.sources.model.slack_parent_channel.slack_channel_id
items.sources.instructions.slack_parent_channel.slack_channel_id
```